Starburst is a plugin listed in the Claude marketplace on claude.com, at claude.com/marketplace/plugins/starburst. Its listing sums up the plugin in one line: "Securely retrieve data from your federated data sources". The retrieval runs through the Starburst MCP server, which is the server that exposes a SQL tool for Claude to use. The listing calls that tool secure and read-only, and the page carries an "Add to Claude" link.